A beta header is how Claude Platform lets a developer use something early. It grants access to experimental features and to new model capabilities ahead of the time when they become part of the standard API. Claude Managed Agents shows the pattern: its agent toolset of built-in tools is in beta on every model and requires the header `managed-agents-2026-04-01`.